**Bootstrap parse errors in Claude Desktop**

A bootstrap parse error occurs when Claude Desktop receives `200` from its bootstrap server, the HTTPS endpoint that returns a user's configuration, but the body is not a JSON object. An empty body triggers it. So does a JSON array, and so does an HTML page from a captive portal or a load balancer. Make sure that proxies between the device and the server do not rewrite the response.